**Q: I gather that with a tier 5 connector in Claude for Manufacturing, the thing to watch is limits and cost as usage grows. Have I got that right?**

You have. The custom-connector skill in Anthropic's Claude for Manufacturing plugin lists failure modes by numbered connector tier, and its tier 5 row names two. The first is task limits on the plan tier. The second is per-task cost that scales with volume nobody budgeted for. The skill tells Claude to state the failure mode for the tier it built before handover, so both points should come up then, along with who is responsible for fixing them.